Who sends the bill, who controls access and who runs the API are three separate questions when a developer uses Claude from Google Cloud. In one offering, billing and access are both handled by Google Cloud, while the API that answers requests is the Claude API as Anthropic operates it. Developers reach that API by way of a Google Cloud project. The offering with this split is called Claude Models on Google Cloud (Anthropic managed).